**When should I try splitting my Claude app across several models to save money?**

Try it last, and in most cases not at all. In an eval-driven cost-reduction search for a Claude-powered app, multi-model topologies, meaning teams of models such as a strong lead with cheap helpers, are Step 6, the final lever. Before that come steps such as checking caching health, choosing a model and effort level, tuning the prompt on the frozen model, and confirming the full configuration. Even then, a team design gets considered only after a task-shape preflight, a check that your task has a shape where a team could pay off. The usual answer from that check is no.